**Q: As far as I know, forking a session always copies everything. What if things went wrong halfway and I want to branch from before that?**

Copying everything is only the default. `fork_session()` in the Python Agent SDK (`claude-agent-sdk`), which copies a session's transcript into a new session, accepts `up_to_message_id`. Set it to a message UUID and the copy ends with that message, which is itself included. Without the argument, the full transcript goes into the fork.

You can get message UUIDs from the `uuid` field of the items that `get_session_messages()` returns:

```python
from claude_agent_sdk import fork_session, get_session_messages

session_id = "550e8400-e29b-41d4-a716-446655440000"
messages = get_session_messages(session_id)
forked = fork_session(session_id, up_to_message_id=messages[0].uuid)
```

An ID that matches no message in the transcript raises `ValueError`.